Claude for Outlook opens the same way in Outlook on the web and in new Outlook on Windows. Open or select a message, select Apps on the message's action bar or More apps on the ribbon, and then select Claude. The add-in's button can also be kept on the ribbon and the action bar: select More apps on the ribbon, right-click Claude, and select Pin.